Parallel agents compare a furniture maker's assembly manuals with its parts database. Some reported mismatches turn out to be false, and nobody noticed that the hardware bags were never examined.

These are two different failures, and the `Workflow` tool description in Anthropic's orchestration mode example for the Claude API (Python, `claude-opus-5-6`) names a quality pattern for each. `Workflow` is the custom tool that splits a task into subtasks and runs them as parallel agents.

Adversarial verification addresses the false mismatches: a second wave of agents checks the first wave's findings against the original material, here the manuals and database. A completeness critic addresses the gap: one agent hunts for whatever the others missed.

Both patterns are plain text in the tool's `description`, not API parameters, so the developer adds similar wording to her own tool. Each extra agent is another conversation and raises token usage.